**Q: Claude Desktop, Claude tab, Manual mode. If the review flags a shell command, do I get an approval prompt?**

No prompt appears. In Claude Desktop 19.28495.1 or later with the Claude API as the inference provider, sessions in the Claude tab in **Manual** mode ask the Claude API to review Claude's shell commands. When that review flags a command, the command doesn't run, and nobody is asked to approve it.

This holds even where `autoModeEnabled` is `false`, and it applies to the runs of a scheduled task and to chats with advanced file analysis on. An administrator can't switch the review off, because Claude Desktop has no setting for that.